**The ticket-deflector gotchas file on "most recent" lookups**

The gotchas file of the ticket-deflector skill, part of Anthropic's small-business plugin, warns about customers who have more than one PayPal transaction. A simple "most recent" lookup takes the customer's latest transaction and treats it as the one the message concerns. According to the file, a customer with two orders, one refunded and one not, will break such a lookup, and the result is the wrong draft reply.